**Choosing an MCP SDK for apps or client credentials**

A developer building a Model Context Protocol (MCP) client that renders interactive HTML inline needs MCP Apps (`io.modelcontextprotocol/ui`). In TypeScript, that support comes via `ext-apps` for the MCP TypeScript SDK, while in Swift the MCP Swift SDK covers it partially. For login-free machine-to-machine auth through OAuth Client Credentials (`io.modelcontextprotocol/oauth-client-credentials`), the MCP Go SDK is marked partial. The community-maintained Extension Support Matrix records all three, and it tracks auth extension support separately from core MCP authorization.